**Adding a background, overlay or border to a Zoom Layers layout**

A Zoom app that needs a static picture in its layout, whether a background, an overlay or a border, supplies the picture as `imageData`, which is mandatory. Placement is optional: horizontal `x` and vertical `y` start at `"0px"` and accept any `PixelValue` (CSS pixels, a percentage or a plain number), while the numeric stacking order `zIndex` falls back to `1`. According to the partner-built Zoom plugin's Layers API reference in Anthropic's knowledge-work-plugins repository, the Zoom Apps SDK method that takes these options is `drawImage`:

```typescript
drawImage(options: DrawImageOptions): Promise<DrawImageResponse>
```